**How do I know what numbers to put in my decision rules before I've tested a single speed change on my Claude API workload?**

Get them from the baseline run. It's the opening run of a measured latency search (many latency changes compared on an eval), and it includes no candidate change at all. You take your current setup alone and run it twice, side by side, over the same tasks.

Since both runs use an identical setup, whatever gap appears between them is noise. Read that gap in two units: seconds and quality. With those figures in hand, you can write the rules with real numbers filled in, such as how near the quality bar a score must be to count as too close to call.